Nomvula leads a support engineering team and has inherited a bot that forwards customer notes into Zoom chat. Reading the code, she finds that raw text goes out unchecked, recipient addresses are never examined, and the client secret is typed directly into a file.

Each problem has a matching rule in the security best practices of the `build-zoom-team-chat-app` skill, which ships in the Zoom plugin of Anthropic's `knowledge-work-plugins` repository. For Zoom Team Chat integrations it says:

- **Sanitize messages**: limit them to 4096 characters, which matches the Team Chat message length limit, and remove control characters.
- **Validate JIDs**, the identifiers for users and channels: check that they have the format `user@domain` or `channel@domain`.
- **Use environment variables** for credentials, and never hardcode them.

Nomvula files three tickets: clean and cap outgoing text, check JID format before sending, and move the secret into an environment variable.